An engineering consultancy's main Slack workspace has had Claude in it since the earlier Claude in Slack app. Fatima, the administrator, now wants to bring in a second workspace used by field inspectors, but she keeps postponing it for fear that the new connection will bump out the old one.

It won't. When an organization that used the earlier Claude in Slack app pairs a new workspace with Claude Tag, the new workspace is added alongside the existing one, not in place of it. A pairing is the link that lets `@Claude` run in a Slack workspace, and one Claude organization can hold several. As an Owner in the Claude organization and a Workspace Admin in the inspectors' workspace, Fatima can click **Connect new** under **Connected workspaces** on the **Slack** page.